The developer of a debate-practice app raises the output limit a little on every round. His theory is that all the reasoning Claude did in previous rounds eats into the allowance for the next answer.

The theory is wrong for the Claude API. Only thinking from the current request counts toward `max_tokens`. That thinking is billed as output, and it also uses the context window. Thinking carried in from earlier requests of the turn in progress, or from earlier turns, never counts toward `max_tokens`, whether the model keeps those blocks or strips them.

So `max_tokens` can be sized for the request at hand, with its own thinking included, and needn't grow with the debate's history. The number to watch over many rounds is context window use, since earlier thinking that stays in the context takes space there and is billed as input.